**Q: What's the recommended way to get a log of every individual Claude Code request, tied to who made it?**

Anthropic recommends placing a gateway between your developers and your API provider. A self-hosted Claude apps gateway records a per-request audit log with IdP identity, meaning the user's identity from your identity provider. You can also use another LLM gateway instead. The same recommendation applies if you want to route Claude Code traffic by data sensitivity. One trade-off should be weighed before you deploy: sessions that go through a gateway aren't eligible for Claude Code's HIPAA configuration, which is the setup for Claude for Enterprise organizations that have HIPAA enabled.